**Conditions, priorities, and approvals in Claude Tag Bundles**

An allow or block rule in a Claude Tag Bundle can carry settings beyond the reach of the Claude Tag API (beta, limited to Claude Enterprise organizations). One example is an approval requirement. Another is a priority of its own, which moves the rule within the order of precedence used to decide requests. A third is a condition on the request, visible as `match.condition`. Any setting that the API is unable to set makes the domain entry read-only, reported in responses as `read_only` with the value `true`.